**I'm new to Claude Code plugins. I assume that with the Langfuse one I can simply describe what I want in ordinary English. Is that right?**

That's right. The Langfuse plugin is used by asking Claude for help with Langfuse tasks in natural language. Langfuse is an open-source LLM engineering platform, and the plugin's listing in the Claude plugin marketplace offers these example requests:

- "Set up Langfuse tracing in my project"
- "Migrate my hardcoded prompts to Langfuse"
- "Query my recent traces using the Langfuse CLI"
- "Add a Langfuse experiment gate to my CI pipeline"
- "How do I capture user feedback with Langfuse?"

Four of them are instructions to carry out a task, and the last is a how-to question.